**Moving my Claude app to Amazon Bedrock. I pass product photos as links today, so I assume that carries over unchanged?**

It doesn't. Amazon Bedrock supports vision through the Messages API for all Claude models, but base64 is the only image source it accepts. The other two source types that the Claude API offers, a URL pointing to a hosted image and a `file_id` returned by the Files API, can't be used on Bedrock.

Your code has to fetch each photo itself, base64-encode it, and embed the encoded data in the request's `image` content block. Check sizes while you're at it: Bedrock's Messages API caps each image at 5 MB, base64-encoded, and has a lower total request size.